**Is a skill just another single YAML file for `ant apply`?**

*My environments are YAML files, so I was about to write `skills/pr-summary.yaml`.*

Skills work differently. For `ant apply` (`ant` CLI 1.30.0 or later), a skill is a whole directory that has a `SKILL.md` file at its root. By convention it sits under `skills/`, and the command uploads the directory to the Claude API as one bundle. A `skills/pr-summary/SKILL.md` with `name` and `description` frontmatter looks like this:

```markdown
---
name: pr-summary
description: Summarize a pull request's changes and risks in the team's review format.
---

# PR summary

List what changed, why, and anything a reviewer should look at closely, in three short sections.
```